State tracking on long-horizon tasks is a strength of Claude's latest models (the Claude 4.6 and later generation). They stay oriented across extended sessions through incremental progress, advancing steadily on a few things at a time and not attempting everything at once. The capability emerges especially across multiple context windows or task iterations, in which Claude works on a complex task, saves the state, and continues in a fresh context window.